**Q: We end up running an older and a newer Claude Code version on one machine. Can the older one damage background sessions the newer one started?**

Two releases added protections. In Claude Code v2.1.195, an older version stopped dropping newer sessions' `state.json` fields and stopped hiding those sessions from `claude agents`, the command that opens the research-preview agent view.

Version v2.1.200 extended the same guarantee to the session list in `roster.json`. An older version that rewrote that list preserved the fields written by a newer version. As a result, sessions started by the newer version kept accepting input after a restart of the supervisor, which manages background session processes.